One toolset per server, neither zero nor two, is the rule when a Claude Messages API request uses the beta MCP connector to reach Model Context Protocol servers. A toolset is the entry in `tools` that configures a server's tools. For a server identified as `example-mcp`, the request includes a single entry like this:

```json
{"type": "mcp_toolset", "mcp_server_name": "example-mcp"}
```

The link is made by `mcp_server_name`, whose value matches the `name` field of the server's definition in `mcp_servers`.